**`mcp.log` in Claude Desktop**

`mcp.log` is the Claude Desktop log file that holds general logging about Model Context Protocol (MCP) connections and connection failures. It sits in Claude Desktop's log directory, which is `~/Library/Logs/Claude` on macOS, `%APPDATA%\Claude\logs` on Windows and `~/.config/Claude/logs` on Linux. Its content differs from that of the `mcp-server-SERVERNAME.log` files in the same directory, which capture the stderr output of one named server.